**Moving an agent from a cloud environment to your own sandbox**

Switching a Claude Managed Agents (beta) workload from a `cloud` environment to a `self_hosted` one, where your own worker runs the file and bash tools, rules out one kind of vault credential. Secret substitution happens as a request leaves the sandbox, and it depends on egress that Anthropic manages. Self-hosted sandboxes are therefore unsupported for credentials whose auth block declares `"type": "environment_variable"`. Before the move, check the vault (the store of secrets that you attach to sessions) for any credential of that type.